The Ironclad and NetDocuments connectors give Claude Cowork direct access to contract documents for review. Ironclad's connector pulls the counterparty draft and the team's playbook from the Ironclad workflow, and both the clause table and the redline are written to the working folder, the folder selected for the task. NetDocuments' connector reads the incoming draft and the playbook from the matter workspace, and the clause table is written to the working folder. The user adds a separate connector for each tool Claude should use and controls permissions and access.